**Q: Plugin author here. `${CLAUDE_PLUGIN_ROOT}` or `${CLAUDE_PLUGIN_DATA}`: which one for what?**

The choice depends on whether the file ships with your Claude Code plugin or has to outlast an update.

`${CLAUDE_PLUGIN_ROOT}` resolves to the directory where the plugin is installed. Use it in hooks for scripts you bundle with the plugin, such as `${CLAUDE_PLUGIN_ROOT}/scripts/format.sh`.

`${CLAUDE_PLUGIN_DATA}` resolves to the plugin's persistent data directory. That is the place for dependencies and for state that should survive plugin updates.

Both placeholders work regardless of the working directory when the hook runs. Prefer exec form for hooks that contain them, and wrap each one in double quotes if you write the hook in shell form.